**Adeel Khan's argument for AI in schools: principle, reports and outlook**

*The principle.* Adeel Khan, founder of the K-12 AI copilot MagicSchool, holds that "AI will never replace a teacher. It's the teacher's expertise that makes a difference, and AI is the assistant." MagicSchool's commitment to "human-in-the-loop" AI assistance matches this view. Its Claude-powered platform takes on administrative tasks so that educators can focus on meaningful interactions with students.

*Reports from schools.* Anthropic's MagicSchool case study says the time saved has improved student outcomes. In Colorado, Aurora Public Schools reported significant advancements in state performance ratings, and MagicSchool users were highly concentrated in the schools that improved most. "When teachers get their time back, we trust teachers to repurpose it effectively," Khan explains. In South Carolina, a large district partner called MagicSchool "the single most powerful tool that's ever been launched in our district."

An individual report came at a conference. A teacher told Khan that a colleague's resignation had left her with numerous Individual Education Plans (IEPs) to finish in two weeks, and that MagicSchool's IEP generator kept her from quitting as well.

*The outlook.* Khan believes that AI can help solve teacher burnout, which he calls an "intractable problem." He also envisions a move from standardized experiences to project-based learning, asking, "What if we asked students to do things that were more tangible and relatable so they build a portfolio of real-world achievements in school?" The future his team is building for has students using AI to explore complex topics, create ambitious projects and even produce professional-quality work while they are still in school.